**Q: What is the floor view in the Claude for Manufacturing daily production report? Does it calculate its own numbers?**

It calculates nothing. The floor view belongs to the `daily-production-report` skill in the Claude for Manufacturing plugin, published in the GitHub repository anthropics/claude-plugins-official. It redraws the plant's own floor as a clean schematic and places each machine's numbers where that machine sits. The skill's reasoning is that a supervisor reads something like "the bottleneck is the second machine in Cell B" faster off a map than off a table. Every number on the schematic is a row of the figures block, the set of figures the report has already computed, so the map displays existing results and never adds a new calculation.